Sixty publishers use a board-game rulebook editor, yet last month's Claude usage pull shows only 47 of them, plus one line with no customer attached. The developer suspects a broken export.

Both results are normal for the Usage and Cost Analytics API when data is grouped by `user_profile_id`. That field identifies a user profile, the per-customer record used in Linked billing under the Claude Platform OAuth Beta Service. Only profiles with usage inside the requested time range get a row, so the 13 absent publishers had none. To display them as zero, join the results against your own customer list.

The unattached line is the row whose `user_profile_id` is null. It collects usage that named no profile, along with usage that's metered outside requests, such as code execution container time. Keep it as a separate line instead of assigning it to a publisher.